**Q: REST-style MCP endpoint with a bearer token. Config for a Claude Code plugin?**

Set `type` to `http`. The plugin-dev mcp-integration reference describes this type as connecting to RESTful Model Context Protocol (MCP) servers via standard HTTP requests, best for token-based auth and stateless interactions. The basic form is:

```json
{
  "api": {
    "type": "http",
    "url": "https://api.example.com/mcp"
  }
}
```

Authentication is added through `headers`, with the bearer token in `Authorization`:

```json
{
  "api": {
    "type": "http",
    "url": "https://api.example.com/mcp",
    "headers": {
      "Authorization": "Bearer ${API_TOKEN}",
      "Content-Type": "application/json",
      "X-API-Version": "2024-01-01"
    }
  }
}
```

The token appears as the variable `${API_TOKEN}` and not as a literal value.